A pub trivia app has Claude play the quiz host, and players expect a reaction as soon as they buzz in. The team pays for quicker replies on Claude Opus 5.5 and wants the same on Claude Opus 5.6, so it plans to change only the model ID.

The quicker replies come from fast mode, which a request asks for with `speed: "fast"`. Claude Opus 5.6 has fast mode on Claude Models on Google Cloud (Anthropic managed) and on Claude Models on Google Cloud (Google managed). When fast mode isn't available for a Claude Opus 5.6 request, sending `speed: "fast"` returns an error.

Before switching, the team should check whether fast mode is available for Claude Opus 5.6 on the platform that the app uses. If it isn't, the quiz host can stay on Claude Opus 5.5 or move to standard speed.